After declining the in-place upgrade to the Claude Team plan, a person has two accounts, a personal one and a separate Team organization, with no data shared across them. Getting from one to the other means clicking the initials or name shown in the lower left corner and then choosing the account to access.